An administrator, Raj, tightened file permissions on a shared build machine. Afterward, a developer's Claude Code session would no longer use its isolated working folder and reported `Refusing to use <path> as an isolation worktree`. The files looked intact, but the folder's `.git` entry had become unreadable.

Claude Code checks a directory's git identity before adopting it as a worktree, the separate checkout in which a session or subagent works. When the directory has a `.git` entry that Claude Code cannot read, it refuses the directory and does not presume that it is safe. The check guards against directories whose git metadata resolves into the main checkout, where ordinary git commands would hit the wrong files. The refused directory stays on disk, and the rest of the message tells Raj which recovery applies.